Log lines reading `[webhook] polled work=...` followed by `[runner] dispatched tool=write ...` are what `npx wrangler tail` shows when the Cloudflare Worker sandbox demo in anthropics/claude-quickstarts is tested. To produce them, a session is created against the demo agent and environment with an opening user message, using the `ant` CLI:

```sh
ant beta:sessions create --agent "$agent" --environment-id "$environment" \
  --initial-event '{type: user.message, content: [{type: text, text: "Write hello.txt, read it back, then grep it."}]}'
```

Both shell variables are IDs taken from the setup lockfile.